**Changing the last `user` message while using async tools**

Working with async tools on the Claude API sometimes requires altering the `user` message most recently sent, specifically after leaving a response out. A continue request cannot do this, since it only adds to what the server has stored. The way through is to modify the history your application holds and send all of it with `"thread": {"type": "create"}`. In the message threads beta (`message-threads-2026-08-12`), this step is a replay, and it produces a new thread.